Literal infringement, the doctrine of equivalents (DOE), indirect infringement, divided infringement and possible invalidity defenses are the items checked in a first look at a patent dispute. They are organized as a first-pass claim chart whose layout is borrowed from `fto-triage`, the freedom-to-operate triage skill. This is how the patent branch works in Anthropic's infringement-triage skill, which belongs to the ip-legal plugin in claude-for-legal and leaves the conclusion to an attorney.